**Worked Example: A Candle Seller Surveys the Competition**

Suppose an Etsy seller of candles adds Competitor Shop Tracker for Etsy, a plugin from the Claude marketplace. The plugin is for tracking competitor shops: it lets a seller follow saved shops, view their public sales, reviews and listing counts, check their most viewed listings, and discover tags missing from the seller's own listing. Its skills are named tasks, and each request below corresponds to one of them.

The seller begins with "Who sells the most in my category?" That question suits top-shops-in-category, which shows a category's leading Etsy shops by sales, reviews or listings. The same skill serves a seller looking for top shops or best sellers in a niche.

Having picked out two shops, the seller asks, "Compare my shop with these two." The skill for this is compare-etsy-shops. It accepts one or more competitors and compares by public figures, most viewed listings, prices and categories. It is also intended for requests to analyze a shop or find competitors.

Next comes "I want to monitor both of them." Tracking, monitoring or watching a competitor shop falls to follow-competitor-shops, which saves the shops to follow. The seller can later use it to see the followed shops with their latest public figures, or to stop following one.

The last request concerns the seller's own product: "Which tags am I missing?" Here find-tag-gaps applies. It finds tags that top Etsy listings share and that the seller's listing does not use.